**Configure options** is the control for setting or changing any of a plugin's configuration options in the Claude Code VS Code extension. It appears as a gear icon on the plugin's row in the plugins dialog. Rows that have a **More actions** (three dots) button instead carry it as an item in that button's menu. Separately, a form appears right after you install a plugin from the dialog, asking for required options that aren't set yet and have no default.